**Music industry data inside Claude**

Someone who wants information about artists, tracks, festivals and charts available within Claude can find a plugin for that purpose in the Claude marketplace on claude.com. The tagline on its page reads: "Music industry data inside Claude — artists, tracks, festivals, charts." A plugin here is an add-on that gives Claude a set of named tools, and this one is called Viberate music data.